**Code review: an alerts tool for a STDIO MCP server in C#**

The change under review adds a weather tool to a Model Context Protocol (MCP) server that uses the C# SDK and the STDIO transport. A tool is a function that the LLM can call with user approval. The submitted draft begins:

```csharp
public static class WeatherTools
{
    public static async Task<string> GetAlerts(HttpClient client, string state)
    {
        Console.WriteLine("Fetching alerts");
        var path = $"/alerts/active/area/{state}";
        // ...
    }
}
```

**Blocking: the console call.** `Console.WriteLine()` sends its text to stdout, and so does `Console.Write()`. In a STDIO-based server that output corrupts the JSON-RPC messages and breaks the server, so neither may appear. If the message is worth keeping, send it through a logging library that writes to stderr or to files.

**Blocking: missing attributes.** The C# SDK defines tools with attributes. The class needs `[McpServerToolType]`, the method needs `[McpServerTool, Description("...")]`, and the file needs `using ModelContextProtocol.Server;` and `using System.ComponentModel;`.

**Requested: describe the parameter.** Put a `[Description]` attribute directly before `string state` to say what the argument holds.

**Requested: uppercase the state code.** The quickstart weather server applies `state.ToUpperInvariant()` to the US state code when it queries the National Weather Service API at `/alerts/active/area/{state}`. Do the same here.

The revised opening looks like this:

```csharp
using ModelContextProtocol.Server;
using System.ComponentModel;

[McpServerToolType]
public static class WeatherTools
{
    [McpServerTool, Description("Get weather alerts for a US state code.")]
    public static async Task<string> GetAlerts(
        HttpClient client,
        [Description("The US state code to get alerts for.")] string state)
    {
        var path = $"/alerts/active/area/{state.ToUpperInvariant()}";
        // ...
    }
}
```